`push_authorization_request()` is a Python function that you write for Sign in with Claude (beta) and run once per click on the sign-in button. It posts a new pushed authorization request to `auth.claude.com` and returns a dictionary with `state`, `nonce`, `code_verifier` and `request_uri`, which goes into the user's session:

```python
par = push_authorization_request()  # on each click, store it in the user's session
```

Steps 2 to 4 of the flow, which check the callback, exchange the code and validate the ID token, read the `state`, `nonce` and code verifier from there.